If your application calls `claude-fable-5-2`, `claude-mythos-5-2`, `claude-fable-5-1`, `claude-mythos-5-1`, `claude-fable-5`, `claude-opus-5-6`, `claude-opus-5-5`, `claude-opus-5`, `claude-sonnet-5-6` or `claude-sonnet-5-5` through the Claude Messages API, it is using a model supported by a beta that makes refusal retries cheaper. A refusal can return a token, and a retry on another model that sends it is billed as if the conversation had begun there. Those ten model IDs form the supported list for fallback credit, enabled with `fallback-credit-2026-07-01`.